A reasonable inquiry and a non-frivolous basis are required for patent infringement contentions and for invalidity contentions, under Rule 11 and Patent Local Rules. For that reason, a claim chart that Claude produces with Anthropic's litigation-legal plugin has the status of a draft and does not count as a contention. The limit is recorded among the patent-mode guardrails of `/claim-chart`, the charting skill in the claude-for-legal repository.